Marek, an IT administrator at a design agency, is filling in a request form in a graphical HTTP client. He wants to check which Anthropic organization the agency's API key is attached to. The URL is in place, but he is unsure where the key goes: in the address, in a request body, or in a header.

It goes in a header. The reference example for the Claude API's Get Current Organization endpoint (`GET /v1/organizations/me`, in the beta section of the API reference) passes the API key as a bearer token, meaning the word `Bearer` followed by the key in the `Authorization` header:

```
Authorization: Bearer $ANTHROPIC_API_KEY
```

Here `$ANTHROPIC_API_KEY` is a shell variable that holds the key. In his client, Marek adds a header named `Authorization` whose value is `Bearer`, a space, and the actual key. The endpoint then returns information about the organization associated with that key.